A migration script reshuffled customer rows in the database of a choir sheet-music annotator. The developer needs to know whether the connection identifier saved for one conservatory is still the right value.

The Claude Console holds the value to compare against. In Linked billing, a beta feature of Claude Platform OAuth, a customer's approval creates a connection between their Claude organization and one of the app's user profiles. The code exchange, where the back end trades the approval code at `auth.claude.com`, returns its ID as `connection_id`. The app's **Overview** tab has a **Linked customers** list that shows each linked customer with the connection ID. The developer finds the conservatory in that list and compares the ID with the stored one. They should match. The stored ID matters because the back end uses it to end the connection later.